**Q: From what I remember, Definely's Claude plugin has one tool for references pointing to a section and another for references found inside a section. Have I got that right?**

You have, judging by the tool names. The Definely plugin in the Claude marketplace lists two cross-reference tools. `find_where_this_section_is_referenced` is named for the places that refer to a given section, and `find_cross_references_in_this_section` is named for the references that a given section contains. A cross-reference is a pointer from one part of a contract to another. Definely's listing names validating cross-references as a capability of its MCP (Model Context Protocol) server and suggests using the server to catch broken links.